**Minutes of nothing after each report request**

Each time Claude calls your report-building tool, several minutes pass with no sign of life from the agent, since the call has no answer until the report exists. The Claude API lets your application acknowledge such a call at once and hand over the finished report in a later message. This capability is called async tools, and it targets long-running custom tools. One caution applies: certain other features are restricted, or can't be used at all, alongside it.